Before recording a screencast for his students, programming instructor Kofi wants Claude Code without the custom bar he added at the bottom months ago, and he has forgotten how he set it up.

That bar is the Claude Code status line, and there are two ways to disable it. The first is to run the `/statusline` command and ask it to remove or clear the status line. Because the command takes natural language, any of these phrasings works:

```text
/statusline delete
/statusline clear
/statusline remove it
```

The second way is manual. Kofi opens the settings.json file that holds the configuration, such as his user settings at `~/.claude/settings.json`, and deletes the `statusLine` field. That field is what tells Claude Code which shell command to run for the bar.